Data gathered across different technologies may need system-level batch correction, and for that case the scvi-tools skill of Anthropic's Bio-Research plugin recommends sysVI in its model selection guide. Modeling transcriptional dynamics through RNA velocity is the task the guide gives to veloVI. For cell type deconvolution, when spatial data is available together with a single-cell RNA (scRNA) reference, the guide selects DestVI.